A failing agent in a Claude Managed Agents workflow run (beta) usually gets one more attempt: the server reruns it on a new thread, and the run's remaining agents carry on. After a second failure, the workflow, the program written by the session's agent, either deals with the problem or lets it end the run. Instruct the session's agent to report any failures, because a run whose program dealt with a failure can still finish as `completed`.